The Ultra plan is the only plan on which you can create a Claude profile, a feature that is in beta. The Free plan can't create one. Once a profile exists, changing plans doesn't take away the username, and a public profile stays public. After a move to Pro or Max, you can remove artifacts from your profile page, but you can't add artifacts or update the ones already there.